**What a tenant administrator can do in Claude for Government**

A tenant administrator in Claude for Government has access to every page in the tenant admin portal. That access covers creating organizations, configuring sign-in and provisioning, writing routing rules, distributing seats, setting spend caps, and setting tenant-wide configuration. In addition, a tenant administrator can open the admin view of any organization and act on that organization's behalf.